**StubHub customer support before and after Claude**

Anthropic's case study of StubHub, the live event ticket marketplace, contrasts the company's earlier support operation with the one it runs using Claude. The table collects those contrasts and notes who makes each claim.

| Measure | Before Claude | With Claude | Claimed by |
|---|---|---|---|
| Customer wait time | Over 20 minutes | Near-instant responses | The case study |
| Customer service operations cost | Baseline | Lower by over 30%, with improved response quality | The case study |
| Tracking orders, getting event updates, accessing tickets before events | Took 20 minutes and required multiple calls | Handled with help from the chatbot | Timothy Addison, StubHub |

The figure of 20 minutes appears twice and refers to different things. In the first row it is how long customers waited for a response, given as "over 20 minutes." In the third row it comes from Addison, StubHub's Engineering Org Chief of Staff, who was describing particular tasks: "Our chatbot helps customers track orders, get event updates, and access tickets before events. These tasks previously took 20 minutes and required multiple calls."

The "after" column rests on StubHub's Claude-powered AI virtual assistant. The case study says that this assistant handles an increasing share of customer issues end-to-end, which is a growing portion and not all of them. Its range covers order tracking, retrieval of event information, help with ticket access and the resolution of policy questions. Customers can reach it around the clock and in any language. No specific Claude model version is attached to these results.